# Plan review: an organization-wide Claude Code marketplace on GitHub Enterprise Server

**Proposal.** "We're on the Enterprise plan. Our internal Claude Code plugins will live in a marketplace repository on our GitHub Enterprise Server (GHES) instance. I'll restructure the marketplace for GHES, add it in the claude.ai organization plugin settings, and ask all users to connect their GitHub Enterprise accounts."

**Comment 1: skip the restructuring.** Hosting on GHES, which Team and Enterprise plans support, is a valid way to distribute internal tooling, and the structure is identical to a github.com marketplace. The differences lie in installation and credentials, which depend on where the marketplace gets added.

**Comment 2: users don't need to connect anything.** For a marketplace in the organization plugin settings, Anthropic's backend does the fetching and syncing with the GitHub App from the admin setup, the app that links GHES to Claude. There is no per-user requirement after it's added. The step you describe belongs to claude.ai user settings, where the backend relies on the submitting user's GitHub Enterprise connection and that user's account must be connected to Claude.

**Comment 3: your own prerequisites are missing.** The person who adds the marketplace needs all three of these:

- The Owner role in the Claude organization, or a Claude Enterprise custom role with its **Libraries** permission at **Can manage**.
- A personal GitHub Enterprise account connected to Claude that has read access to the marketplace repository.
- The GitHub App installed on that repository.

**Comment 4: add a step for the source.** When adding the marketplace, select the GHES instance as its source.